Three protected MCP servers mean three runs through the server setup, and the operator of the self-hosted Claude Managed Agents server carries out each one. Every run opens by having the owners of that MCP server and of its authorization server prepare their own systems to accept the signed JWTs that are traded for per-agent OAuth tokens. Those JWTs are workload authorization grants, which are in beta.